Each morning a weather app turns forecast data into a ten-word headline. Its maintainer swaps Claude models often and wants a speed setting that survives those swaps without edits to the request code.

Low effort is the portable choice. Effort applies whether or not a model lets you turn off thinking, so `low` works on both kinds of model. Turning off thinking through `thinking.type` on the Messages API is tied to the model: Claude Haiku 5.5 accepts `"disabled"`, Claude Sonnet 5.5 accepts `"between_tools"` (each at `high` effort or lower), and many models accept neither.

Claude Sonnet 5.6 shows the risk. It always thinks, so code that turns thinking off fails on it, and the recommended way to move there from thinking off is to start at `low` effort. Turning thinking off makes sense for the headlines only if measurements show that `low` is still too slow.